**The task folder after Delete (Claude Code Desktop)**

`~/.claude/scheduled-tasks/<task-name>/` is the folder that holds a local scheduled task's `SKILL.md` file, the file containing the task's prompt. If you set the `CLAUDE_CONFIG_DIR` variable, the folder is `scheduled-tasks/<task-name>/` under that directory instead. Deleting the task in Claude Code Desktop leaves this folder on disk. To remove it, delete it yourself.